Implementation support, interoperability, and further evolution of an already published extension are what currently occupy the Skills Over MCP Working Group, the Model Context Protocol (MCP) group responsible for agent skills. The proposal behind that extension is no longer an open draft, because it has reached Final status. That proposal, titled Skills Extension, carries the number SEP-2640.